**Proxy dropped the connection mid-upload, so I never saw a status code**

*My laptop lost its VPN while pushing a plugin build through the Claude Platform Plugins API. No response at all. Can I assume the server never got it?*

You can't. A lost response leaves the outcome open, and so does a `5xx` or an error that might follow a retry of your own. In each case the first attempt may already be stored. Find out what it stored before you continue, because no Plugins API endpoint accepts an `Idempotency-Key`, a repeat can store the same files twice, and a single version cannot be deleted. After Create a version, list the plugin's versions and look for yours. After Create a plugin, send the create again and read the response.